**Q: We have eight people on Claude Team and one is leaving mid-cycle. Do we get anything back for his seat, or is that money just gone?**

You get a prorated credit for the current billing cycle if the member you remove occupied an additional seat. A Claude Team plan includes five members by default, and additional seats are the ones beyond those five. With eight members, your organization has three additional seats, so the credit applies if your departing colleague held one of them. The credit is tied to additional seats rather than to the five included members. Time the removal with care, because removing a member from a Team plan ends his access to Claude immediately.